Users on a 1M model in Claude Code may prefer the auto-compact safety net at its former position. Restoring it is possible as long as the installed version is Claude Code v2.1.221 or newer. According to Lydia Hallie's article "Maximizing the value of your Claude Code sessions," the way to move the safety net back is to enter `/autocompact 200k`.